Scientists using a lab-notebook tool get a coding helper that writes analysis scripts, but it runs at `low` effort and pauses for a click after every edit. The product owner wants better scripts and leaner token use.

Three changes help a coding product on Claude Sonnet 5 with both performance and token efficiency. First, set effort, the parameter that trades intelligence against token spend, to `high` (the default) or `xhigh`. Second, add autonomous features such as an auto mode. Third, reduce how many human interactions the product requires.

Fewer interactions put more weight on the opening message, which should specify the task, the intent and the relevant constraints:

```text
Task: plot growth curves from plate_reader.csv.
Intent: compare the four strains side by side.
Constraints: keep the raw file unchanged; one figure only.
```